**Two history entries after a tool has run**

The quote string is ready, and Claude has not seen it yet. An application using client-side tools with the Claude API first records the response that asked for the tool, as `{"role": "assistant", "content": response.content}`. Next comes a message with the `user` role, whose content list holds the output as text along with the `id` taken from the requesting `tool_use` block. In Python:

```python
{
    "role": "user",
    "content": [
        {"type": "tool_result", "tool_use_id": tool_use.id, "content": f"{result}"}
    ],
}
```

The block inside that list is the `tool_result`.